# Quick reference: blocks and settings that control resource lifecycle in the Anthropic Terraform provider

Several Terraform constructs decide whether a Claude Platform object is adopted, readdressed, released or archived.

| Construct | Use it to | Note |
|---|---|---|
| `import` block | Adopt an existing object | Takes `to` and `id`; each resource's Terraform Registry page shows its import ID |
| `moved` block | Change a resource's address without archiving it | Can't change the type; the plan stops with `Unable to Move Resource State` |
| `removed` block with `lifecycle { destroy = false }` | Stop managing a resource without archiving it | See the example below |
| `lifecycle { prevent_destroy = true }` | Guard a resource | Add it to anything a mistaken plan must never archive |
| `deletion_protection = false` | Allow a protected resource to be destroyed or replaced | Apply it on its own first; after a replacement, set `true` and apply |
| `lifecycle { create_before_destroy = true }` | Rename a service account that a federation rule targets | The new account is created and the rule updated before the old account is archived |

```hcl
removed {
  from = anthropic_workspace.research

  lifecycle {
    destroy = false
  }
}
```

**After writing an `import` block,** run `terraform plan -generate-config-out=generated.tf`, supply the missing values in `generated.tf`, check with `terraform plan`, and run `terraform apply`.

**To turn an `anthropic_workspace` into an `anthropic_beta_workspace`,** use the steps on the `anthropic_beta_workspace` Registry reference page.

**A service account rename is a replacement,** so it combines two rows. Add `create_before_destroy`, switch deletion protection off in an apply of its own, change the name and apply, then set `deletion_protection = true` and apply once more.